**Q: My parser strips Claude's intro sentence with a regex, and it's fragile. Does the Claude API have something sturdier, and is there a catch?**

Structured outputs are meant for this case. You supply a schema and the feature enforces the output shape, which suits any situation where a free-text answer would come with a preamble or need parsing.

The catch is compile time. A schema that is new, or one you've changed, pays a one-time wait while it compiles. The compiled schema is then cached, but only for a while after its last use, so a schema that sits idle long enough drops out of that cache. Check the Structured Outputs documentation for availability, parameters and limits before replacing the regex.